In July 2026, AI spending began to fall at a legal document delivery company even as its usage continued to grow, after rising through the spring while its agents entered production. Efficiency work produced the turn. The company directs money toward vertical, operational tools and agents whose return can be measured, and it keeps horizontal chat and ideation widely used with costs held in check. Each dollar is broken out by vendor, tool, team and use case. The company is ABC Legal, and the fleet runs on Claude Managed Agents.